**I assumed the toolset-level policy is the master switch that beats the per-tool settings. Correct?**

It's the reverse. In Claude Managed Agents on Amazon Bedrock (beta), the policy in a toolset's `default_config` (Java, PHP: `defaultConfig`; C#, Go: `DefaultConfig`) gives way to the policy on an individual `configs` entry (C#, Go: `Configs`).

This matters in read-modify-write code. Suppose an entry was saved as `always_allow`. You read the agent, change the toolset's policy to `always_ask`, and send the entry back as you read it. The entry keeps `always_allow`, so that tool's calls still run without approval. To hold them for a person, set `{"type": "always_ask"}` on the entry too. For an MCP tool, the entry applies only when it has the tool's exact name.